An IT help desk bot runs on Claude in Microsoft Foundry, and employees complain that long troubleshooting guides take too long to finish printing. The developer wants to know which models can write faster there.

Fast mode offers up to 2.5x higher output tokens per second from the same model at premium pricing, and on Microsoft Foundry it is available through the Messages API. Which model has it depends on the hosting. On Microsoft Foundry (hosted on Azure), it is available for Claude Opus 5.5. On Microsoft Foundry (hosted on Anthropic), it is available for Claude Fable 5.2 and Claude Mythos 5.2.

A bot that needs Claude Opus 5.5 therefore uses the Azure-hosted option, while one built on Claude Fable 5.2 or Claude Mythos 5.2 uses the Anthropic-hosted option. In both cases, requests go to a deployment of the fast mode model, whose ID ends in `-fast`, and omit `speed`.